**Why does the jq filter for SPIRE's JWT output start with `.[0]`? I expected a plain object.**

With `-output json`, `spire-agent api fetch jwt` returns a two-element array: the SVID response followed by the bundle response. Index `0` selects the SVID response, and the rest of the path reaches the bare JWT-SVID that you inspect when verifying Claude API federation:

```bash
spire-agent api fetch jwt \
  -audience https://api.anthropic.com \
  -socketPath /run/spire/sockets/agent.sock \
  -output json \
 | jq -r '.[0].svids[0].svid'
```

If your SPIRE version has no `-output` flag, the command prints a labeled block instead of JSON. Drop the flag and extract the token line from the default output with `awk '/^[[:space:]]*eyJ/{print $1; exit}'`.